**Q: Zoom Video SDK callbacks on Windows run on my main thread, don't they? I was planning to update shared state directly from them.**

A: They don't. In the Zoom Video SDK for Windows, callbacks execute on SDK threads, not on your application's main thread. The Zoom plugin's video-sdk/windows skill draws four rules from this. Keep heavy operations out of callbacks. Never call `cleanup()` from within a callback. When data needs to reach the UI thread, pass it through a thread-safe queue. And when you access shared state, protect it with a mutex. For your plan, that last rule applies directly: updates to shared state from a callback need mutex protection.